**I want my Terraform-managed Claude agent deployment to clone a GitHub repo at one exact commit instead of whatever is on the default branch. How do I pin it?**

Use the `commit` option under `checkout`. In the Anthropic Terraform provider's `anthropic_beta_deployment` resource, a GitHub repository is attached through `resources.github_repository`, and its `checkout` attribute picks a branch or a commit. The `resources.github_repository.checkout.commit` object has a single optional attribute, `sha`, a String holding the full commit SHA to check out. Give the full SHA rather than a shortened one:

```terraform
checkout = {
  commit = {
    sha = "<full commit SHA>"
  }
}
```

Without `checkout`, the repository's default branch is used.